Azure's built-in PgBouncer counts, like any other PgBouncer, when self-hosted Claude Managed Agents servers reach the database in transaction mode. In that mode, release 0.20.0 requires PgBouncer 1.26 or later; otherwise agents' sessions can end permanently. The old release, however, can stall behind 1.26 or later. Leave transaction mode before you upgrade, and go back to it on PgBouncer 1.26 or later only when you're sure that you'll keep 0.20.0.